**Does spiffe-helper need to be told to run as a daemon?**

No. spiffe-helper, the sidecar that fetches and refreshes JWT-SVIDs (SPIRE's signed JWT identities) for Claude API federation, starts in daemon mode by default, and writing `daemon_mode = true` only makes that explicit. The helper is pointed at the SPIRE Agent socket through `agent_address`, and asked for a token with Anthropic's audience through `jwt_svids`:

```text
agent_address = "/run/spire/sockets/agent.sock"

jwt_svids = [{
    jwt_audience       = "https://api.anthropic.com"
    jwt_svid_file_name = "token"
}]
```

All three settings live in the file `helper.conf`.